Deposition topics can come straight from the holes in a proof chart, and the testimony from the deposition can then fill cells in that chart. Anthropic's claude-for-legal `/claim-chart` skill, in the `litigation-legal` plugin, describes this loop with `litigation-legal:deposition-prep`. The starting point is an element chart cell marked `needs-discovery`, which the skill says often turns into a topic for the deposition.